Some Claude API calls from a platform aren't made for any customer, because the platform is using Claude itself. A platform offering Enterprise Frontier Safeguards (EFS) on Claude Platform leaves the user profile ID off such calls, so no customer's ID is placed in the `anthropic-user-profile-id` header. It also keeps them out of the workspaces that carry customer traffic and sends them through its internal organization.